Not every job that comes up while shortening the wait in a Claude API application stays inside the latency workflow. The claude-api skill lets that workflow pass work to a related one, and agreeing to the move starts the other workflow without approving its billed runs or sign-offs in advance. The workflow doing the passing is `latency-optimize`, and it has four possible destinations: `prompt-audit`, `build-eval`, `preserved-thinking-migration` and `hillclimb`.